For fully-managed connectors and Tableflow to reach cloud provider (CSP) resources through a short-lived assumed identity, a user can configure a Confluent Cloud provider integration. Claude's plugin marketplace lists a skill that walks the user through the setup of that integration and through its validation. Part of the Streaming Skills Plugin, it goes by the name `confluent-cloud-provider-integration`.